# Worked Example: Famous Numbers With the Anthropic Ruby SDK

The goal is to ask Claude Opus 5.6 for a short list of famous numbers and get back Ruby objects. The feature involved is structured outputs on the Claude API, which makes the response match a schema, and the Anthropic Ruby SDK builds that schema from model classes.

```ruby
class FamousNumber < Anthropic::BaseModel
  required :value, Float
  optional :reason, String, doc: "why is this number mathematically significant?"
end

class Output < Anthropic::BaseModel
  required :numbers, Anthropic::ArrayOf[FamousNumber], min_items: 3, max_items: 5
end

message = client.messages.create(
  model: Anthropic::Model::CLAUDE_OPUS_5_6,
  max_tokens: 1024,
  messages: [{ role: "user", content: "give me some famous numbers" }],
  output_config: { format: Output }
)

message.parsed_output
# => #<Output numbers=[#<FamousNumber value=3.14159... reason="Pi is...">...]>
```

Start with one item. `FamousNumber` subclasses `Anthropic::BaseModel` and lists its fields: `required` declares `value` as a `Float`, and `optional` declares `reason` as a `String`. The `doc:` keyword gives `reason` a description in the schema, which says what the field is for.

Next comes the wrapper. `Output` holds a typed array written as `Anthropic::ArrayOf[FamousNumber]`. The size limits `min_items: 3` and `max_items: 5` follow it as keywords of the `required` call. They do not go on `ArrayOf`.

The request passes the class itself, `Output`, as `format` inside `output_config`. After the call returns, `message.parsed_output` is an `Output` instance, and its `numbers` field contains `FamousNumber` objects.